`contact_center_sms:write:admin` is a Zoom classic OAuth scope in the SMS category of the classic scopes reference, which belongs to the Zoom plugin's oauth skill (partner-built/zoom-plugin in anthropics/knowledge-work-plugins). Its description is simply "send sms". Exactly one API is associated with it, Send an SMS, and it is the only scope listed in that category.